**From list matching to marked user profiles**

Matching your customers against Anthropic's eligibility list happens on your own systems, and it is one way to test them against Anthropic's criteria for zero data retention (ZDR). That test comes first. Next, traffic from eligible customers is kept apart from all other traffic. Marking the eligible customers is done after their user profiles exist. Together these stages form the end-customer ZDR eligibility workflow on Claude Platform, which covers certain models.